**Q: Scopes for changing teams in Zoom Contact Center?**

Three OAuth scopes split the work, according to the granular scopes reference (`granular-scopes.md`) in the Zoom plugin from Anthropic's knowledge-work-plugins repository.

| Scope | Teams API endpoints |
|---|---|
| `contact_center:write:team:admin` | Create a team, Assign team agents, Assign team supervisors |
| `contact_center:update:team:admin` | Update a team, Move a team |
| `contact_center:delete:team:admin` | Delete a team, Unassign team agents, Unassign team supervisors |

Assigning and unassigning sit under different scopes. Adding an agent or supervisor to a team is a write operation, while removing one requires the same delete scope that deleting the whole team does. Moving a team counts as an update.